Because the Word-path instructions fully specify how the renderer scripts behave, Claude is directed not to inspect those scripts. Opening them is ruled out, and so is using cat, head or grep on them, for every file in the `scripts/` folder. Claude still runs `render_all.sh` to produce the Word documents. The restriction is written into k12-lesson-differentiation, a skill in Anthropic's anthropics/k12-teacher-skills GitHub repository.